A freelance marketing consultant on a Claude Pro plan uses Claude heavily for client writing. He has an idea for stretching his allowance: move the spreadsheet work into the Excel add-in, which he assumes has its own separate pool of usage, and save his regular account for everything else.

The assumption is wrong. Use of Claude for Excel is associated with his existing Claude account, the one he signs in with after activating the add-in, and it is subject to the same usage limits. Installing the add-in does not give him a second set of limits.

Claude for Excel, generally available on Pro, Max, Team, and Enterprise plans, is still a good fit for his campaign budgets, because it works inside the open workbook. He should plan his spreadsheet sessions around the limits of the account he already has.